Tomás is configuring a low-code workflow tool at a logistics firm. One step should look up an invitation to join the firm's Anthropic organization, and the tool's form has two empty boxes: "HTTP method" and "path". His first guess was POST with the identifier in a JSON body.

The step he needs is the Claude API's Get Invite endpoint, which retrieves one invite by ID. Its method is GET, and its path is `/v1/organizations/invites/{invite_id}`. The ID belongs in the path itself, replacing the `{invite_id}` placeholder. With the host included, Tomás's request line looks like this:

```
GET https://api.anthropic.com/v1/organizations/invites/invite_015gWxCN9Hfg2QhZwTK7Mdeu
```

He selects GET in the first box and maps the stored invite ID into the last segment of the path.